# Pull Request: Attach Linear to Individual Release-Notes Sessions

**Stack:** Python SDK, Claude Managed Agents (beta, `managed-agents-2026-04-01`).

**Why.** Our release-notes agent is shared by many sessions, and only a few need to read Linear issues. Editing the agent for those few is unnecessary, since a session's `agent.tools` and `agent.mcp_servers` can be updated without a new agent version.

**Change.**

```python
client.beta.sessions.update(
    session.id,
    agent={
        "tools": [
            {"type": "agent_toolset_20260401"},
            {"type": "mcp_toolset", "mcp_server_name": "linear"},
        ],
        "mcp_servers": [
            {"type": "url", "name": "linear", "url": "https://mcp.linear.app/sse"}
        ],
    },
)
```

Linear is listed twice on purpose. The `mcp_servers` entry gives its name and URL, and the `mcp_toolset` entry in `tools` refers to it by that name.

**Preconditions.** The caller runs this only on an `idle` session with no open workflow run.

**Scope.** The update is local to the one session. The underlying agent keeps its configuration, and the same would hold for changed permission policies or per-tool web settings.

**Risk.** Each array sent becomes the new value in full. These sessions start with only `agent_toolset_20260401` and no MCP servers, so the literal arrays lose nothing. For a session with other entries, we would `GET` it, modify the array and `POST` the complete result back.

**Out of scope.** A teammate asked to change `skills` in the same call. That isn't possible: `tools` and `mcp_servers` are the only parts of the agent configuration that change after creation, while `model` (with its `inference_geo` pin), `system` and `skills` keep their creation-time values.